**Q: My Claude Code sandbox allows a whole family of domains with a wildcard. How do I exclude just one of them without rewriting the allowlist?**

Use the `sandbox.network.deniedDomains` setting, which was added in Claude Code 2.1.113 on April 17, 2026. It blocks specific domains even when a broader wildcard in `allowedDomains`, the sandbox's list of permitted domains, would otherwise let them through.

Keep the wildcard in `allowedDomains` as it is and put the domain you want to exclude in `sandbox.network.deniedDomains`. When a domain is both denied there and covered by the wildcard, it is blocked. The setting requires 2.1.113 or later, which `claude --version` will confirm.